To avoid paying full price for repeated text, the maker of a podcast show-notes generator wrote a helper that tracks which parts of his prompt were sent earlier and tags each of them. Claude prompt caching does not need that bookkeeping. One cache breakpoint, a content block carrying `cache_control`, at the end of the static content can be enough. Automatic prefix checking then finds the longest prefix that a prior request already wrote to the cache.

```json
{
  "model": "claude-opus-5-6",
  "max_tokens": 1024,
  "system": [
    { "type": "text", "text": "<style guide>" },
    {
      "type": "text",
      "text": "<sample show notes>",
      "cache_control": { "type": "ephemeral" }
    }
  ],
  "messages": [{ "role": "user", "content": "<episode transcript>" }]
}
```

Here the single marker covers both system blocks. The check only matches entries that earlier Messages API requests wrote, and it examines at most 20 block positions per breakpoint.